**No Knowledge Graph connector here. Does the k12-lesson-plan-creation skill still work, and will I be able to tell the difference?**

It still works, and the plan discloses the gap. When the Learning Commons Knowledge Graph isn't connected, Anthropic's k12-lesson-plan-creation skill directs Claude to draft from its best knowledge and put this footer on the lesson plan: "Generated without the Learning Commons Knowledge Graph. Standards and misconceptions reflect general best practice." The skill also sets two prohibitions for that situation. Claude may not make up Knowledge Graph citations, and it may not credit content to curriculum materials it has never seen.